The manager of a physician group has a contract renewal with an insurer coming up. She wants to know whether the group's reimbursement is in line with what others receive, and what that insurer pays in her part of the country.

Both questions match uses that the Claude Marketplace listing names for the Turquoise plugin, which connects Claude to Turquoise Health's healthcare pricing data. According to the listing, the plugin is useful for four kinds of work: benchmarking reimbursement rates, sizing markets, understanding what a payer pays in a given geography, and comparing rates across providers and plans. Her first question is the benchmarking case, and her second concerns a payer, here the insurer, in one geography. The plugin supports this by letting her analyze in-network rates across service categories. She starts by selecting "Add to Claude" on the Turquoise listing.